Before removing a target that a departing team no longer needs, Dmitri, a systems administrator, wants his Go command-line tool to show that target on screen and ask for confirmation.

Two beta methods in the Anthropic Go SDK handle a single target of a Claude Tag bundle. `client.Beta.Organization.ClaudeTag.Bundles.Targets.Get` sends GET and `Targets.Delete` sends DELETE, both to `/v1/organizations/claude_tag/bundles/{bundle_id}/targets/{target_id}`. Each takes a context, a `targetID` string and a params struct. `Get` returns `*anthropic.BetaClaudeTagBundleTargetUnion`, which the tool displays. `Delete` returns `*anthropic.BetaClaudeTagDeletedBundleTarget`, a separate type. Both also return an error.

```go
var get anthropic.BetaOrganizationClaudeTagBundleTargetGetParams
target, err := client.Beta.Organization.ClaudeTag.Bundles.Targets.Get(ctx, targetID, get)

// after confirmation
var del anthropic.BetaOrganizationClaudeTagBundleTargetDeleteParams
deleted, err := client.Beta.Organization.ClaudeTag.Bundles.Targets.Delete(ctx, targetID, del)
```

Dmitri passes his SDK client as `client` and fills in both params structs.